**Once the Sitelas plugin from the Claude marketplace has published a site, it still helps with changes and upkeep, right?**

Right, according to its listing. Sitelas is a plugin for building, editing and publishing real websites from the conversation, and the listing names three kinds of help that follow publication. The first is editing the site. The second is answering the messages that arrive through the site's contact form. The third is connecting your own domain to the site. In the listing's words, Sitelas publishes the site on your approval and "then helps you edit it, answer its contact-form messages and connect your own domain."